# Claude Tag settings: matching names across the API, the SDKs and claude.ai

The Claude Tag API is a beta feature, with the beta header `experimental-claude-tag-2026-10-21`, and only Claude Enterprise organizations can use it. It has six settings. A request can include any of them, because each is optional, while a response always carries all six.

An organization owner changes the same settings in claude.ai at **Organization settings > Claude Tag**. A channel's page there uses its own labels, so a developer and an owner can be discussing one setting under two names.

| API name | Label on a channel's page | What it controls |
| --- | --- | --- |
| `enabled` | Enable Claude Tag in this channel | Whether Claude is on |
| `instructions` | Channel instructions | Standing guidance read in every session |
| `model` | Model | Default model for new and running sessions |
| `environment_id` | Environment | Where sessions run |
| `guest_policy` | How should Claude work in channels with guests | What Claude does while a Slack guest is in the channel |
| `reply_mode` | How Claude participates | How Claude takes part in the channel |

Four SDK languages spell some of these names differently:

| API name | C# and Go | Java | PHP |
| --- | --- | --- | --- |
| `enabled` | `Enabled` | same | same |
| `instructions` | `Instructions` | same | same |
| `model` | `Model` | same | same |
| `environment_id` | `EnvironmentID` | `environmentId` | `environmentID` |
| `guest_policy` | `GuestPolicy` | `guestPolicy` | `guestPolicy` |
| `reply_mode` | `ReplyMode` | `replyMode` | `replyMode` |

The environment setting is the easiest to mistype when porting between Java and PHP, because Java ends it in `Id` and PHP in `ID`.